A newly hired internal auditor asks a colleague why the company doesn't run its own logging system for every place employees use Claude, and why an August 2026 announcement drew the team's attention.

According to Anthropic, security and compliance teams rely on Claude's Compliance API to see how Claude is used across their organization. The uses Anthropic names are audits and eDiscovery, and the API serves them without the team deploying separate logging infrastructure for each surface, meaning each product or app where people reach Claude.

The announcement of August 11, 2026 extended the API's coverage to Claude Cowork and Claude Code. Anthropic said that this "closes a gap: those sessions now show up alongside Claude chats." The auditor can therefore look at chats, Cowork sessions, and Claude Code sessions through one interface.